**Why does my Zoom WebSocket drop when nothing is happening for a while?**

Zoom closes WebSocket connections that sit idle, according to the `setup-zoom-websockets` skill in the partner-built Zoom plugin, which lives in the anthropics/knowledge-work-plugins repository on GitHub. A Zoom WebSocket is a persistent connection that your app opens to Zoom in order to receive event notifications such as `meeting.started`. The skill says these connections require periodic heartbeats. A heartbeat is a small message, such as a WebSocket ping, that your client sends at regular intervals so the connection does not go idle. If your client only listens and never sends one, a quiet stretch can end with Zoom closing the socket.